**An HTTP hook whose request skipped the proxy**

Suppose an HTTP hook in Claude Code is meant to reach a server on your own computer and reports a problem that mentions your proxy. Confirm that the hook's server is actually up on that machine, or carry out whatever fix the message itself describes. The wording that identifies this case is `It went directly, not through your proxy`.